A user who wants Claude to start web tasks in the other browser has three places to look. The first is **Settings > Capabilities**, under **Where Claude works**; when that isn't shown, the next is **Settings > General**, under **Tasks**. Users whose message box shows **Chat** and **Cowork** (the legacy layout) go to **Settings > Cowork**. In each place, the choice between **Chrome (Claude in Chrome)** and **Built-in browser** is labeled **Preferred browser**, and it applies when the organization has enabled both browsers.